Advisor tool (beta) output is encrypted on Claude Opus 5.6: every supported advisor model returns its advice in encrypted form. Switching to a different supported advisor doesn't change that. The effect falls on Messages API code migrating from Claude Opus 4.8, Claude Opus 4.7, Claude Opus 4.6 or Claude Sonnet 5. If such code reads the advice text, it has to be updated as part of the move to `claude-opus-5-6`.